**Where did that file go?**

A help desk lead keeps getting one ticket in different words: Claude said it made a file, and the employee cannot locate it. She wants a short checklist for her team.

In Chat and Cowork on Claude Desktop for Claude for Government, Claude creates files on the user's device in places such as these:

1. A folder that the user attached to a Cowork task.
2. The working folder that each task or conversation has inside the application data directory (`%LOCALAPPDATA%\Claude-3p` on Windows, `~/Library/Application Support/Claude-3p` on macOS, `~/.config/Claude-3p` on Linux).
3. For artifacts, the interactive pages that Claude writes, the user files directory, which defaults to `~/Claude`.

Her technicians can ask whether the employee attached a folder and whether the output was an artifact, then check the matching location.